Between 3 and 10 leads arrive each day at the AI-native engineering firm Blank Metal, and working through them by hand used to mean days of research, scoring and data entry. Elli Rader, the Chief Revenue Officer, reports that one day's worth now takes a couple of hours, with a saving of at least a couple of hours daily across four people. She attributes the change to the lead processor plugin she built in Claude Cowork.